Game nights at a board-game café have a guest limit, and the owner's Python assistant enforces it by raising an exception. The developer is moving off a hand-coded Claude loop and wonders whether that check must be rewritten.

It can stay as it is. Anthropic's calendar example raises the same error in both styles. In the hand-written `run_tool` dispatcher:

```python
if "attendees" in tool_input and len(tool_input["attendees"]) > 10:
    raise ValueError("Too many attendees (max 10)")
```

In the function decorated with `@beta_tool`:

```python
if attendees and len(attendees) > 10:
    raise ValueError("Too many attendees (max 10)")
```

What changes is who handles the exception. A manual `client.messages.create` loop must catch it and return a `tool_result` with `"is_error": True`, the flag that marks a failed call. The tool runner, `client.beta.messages.tool_runner()` in the Python SDK's beta namespace, does that error wrapping internally, so the café's code needs no `try` around the tool.